**ant command for a session's files?**

*Shell script, `ant` CLI, Claude Managed Agents session ID in hand. Which flags?*

Use `beta:files list` with two flags:

```
ant beta:files list --scope-id <session_id> --beta managed-agents-2026-04-01
```

`--scope-id` is the CLI form of the Files API's `scope_id` filter. Give it the session ID exactly as session creation returned it, for example `sesn_011CZx...`. `--beta` supplies `managed-agents-2026-04-01`, the beta header that this filter requires, so keep it in the command. Expect the result to hold the files the agent wrote to `/mnt/session/outputs/` as well as the inputs you mounted. If your script runs the moment the session goes idle, allow for an indexing lag of about 1-3 seconds.